The sandbox-per-session pattern is one way to deploy self-hosted sandboxes for Claude Managed Agents. Under this pattern, every session runs in a fresh sandbox, and that sandbox can have its own filesystem, its own resource limits and its own network controls. Managed Agents is a beta feature on both the Claude API and Claude Platform on AWS, and its beta header is `managed-agents-2026-04-01`.